**Three tool names that do not raise a plugin's classification**

`AskUserQuestion`, `TodoWrite`, and `ToolSearch` can be pre-approved, singly or together, without making a plugin version `privileged`; an empty list is equally harmless to the classification. Pre-approving anything beyond them does count, and the file's role is irrelevant: an ordinary Markdown file is examined just like a skill or a command. The frontmatter entry in question is `allowed-tools`, one input to the `reach` value in the Claude Enterprise Plugins API.